A timer meant to measure how long a dynamic workflow run has been executing in Claude Managed Agents (beta) should not start when the run is announced. Some time can pass between the announcement and the moment work begins, and a run that is idle from the outset might report the paused state, `workflow_run.status_idle`, before it ever reports running. The timer belongs on `workflow_run.status_running`. The announcement itself, which is always followed by a status event of some kind, is `workflow_run.created`.